On each startup, a fitness coaching service reads its Claude agent back from the API, compares it with a local config object, and pushes a change when the two differ. They always differ, even though nobody has edited the config in weeks.

The cause is the full equality check. In Claude Managed Agents, a read of an agent can hold fields and defaults that the developer never sent, so the returned object need not match the local one exactly. To tell whether the agent needs an update, the service should compare only the fields it set, such as each custom tool's `name`, `description`, `input_schema` and `permission_policy`. Custom tools are the ones the service executes itself.

When a real difference turns up, the update replaces `tools`. Each custom tool must carry its `permission_policy` again, or it silently resets to the default, `always_allow`.